**`permission_policy` on the `edit`, `glob`, `grep` and `read` tools**

`permission_policy` is the permission policy for tool execution in `anthropic_beta_bedrock_agent`, the Anthropic Terraform provider's data source for a Managed Agents agent on Amazon Bedrock. On the `edit`, `glob`, `grep` and `read` configs under `tools.agent_toolset_20260401.configs`, it contains three read-only nested attributes: `always_allow`, `always_ask` and `auto`. Each has type Attributes, yet the generated schema lists no fields inside any of them. The provider is in public beta.

```
tools.agent_toolset_20260401.configs.edit.permission_policy.always_allow
tools.agent_toolset_20260401.configs.edit.permission_policy.always_ask
tools.agent_toolset_20260401.configs.edit.permission_policy.auto
```